**`rule_id` for domain entries**

`rule_id` carries a domain entry's `id` on the Activity Feed events `ccr_agent_proxy_rule_created`, `ccr_agent_proxy_rule_updated` and `ccr_agent_proxy_rule_deleted` when they concern an entry in a Claude Tag Bundle. The created event is also used for credentials. In that case `injected_credential_id` holds the credential's `id`, whereas for a domain entry the field is unset. The Claude Tag API is in beta and restricted to Claude Enterprise organizations.